Two forecast providers feed a ski-resort operations agent, and the developer called both of them `weather`. He also wonders whether one provider's very long address will be accepted.

Both questions fall under the rules for the `mcp_servers` array in Claude Managed Agents (beta, header `managed-agents-2026-04-01`), where an agent declares its Model Context Protocol (MCP) servers:

- `name` is required, runs 1–255 characters, and must be unique within the agent, so the providers need distinct names such as `weather-valley` and `weather-summit`.
- `url` is required, holds the remote server's endpoint, and can be up to 2,048 characters.
- `type` is required, and its only accepted value is `"url"`.
- One agent can declare up to 20 servers.

With two servers, he has room for 18 more on the same agent.